**When the ai-governance-legal plugin brings in another person**

Anthropic's `ai-governance-legal` plugin, part of the `claude-for-legal` repository, learns during its cold-start interview when a user should involve someone else. Two answers govern this: the user's role and the user's practice setting.

Role matters when the user is not a lawyer. The `cold-start-interview` skill has Claude tell such users that the plugin will stop ahead of steps with legal consequences. Its examples are approving an AI use case for deployment, signing a vendor AI agreement and certifying an impact assessment. At each pause the plugin asks whether the user has reviewed with an attorney, and it prepares a short brief to make that conversation fast. The skill grounds this in a distinction: the plugin is good at research, organization and structure, while licensed legal judgment about a specific situation is something a tool can't give. It also says that a few hours of a lawyer's time at the right moment usually costs less than the mistake.

Practice setting changes what escalation means. A solo practitioner or a small firm without a hierarchy is not asked "who approves above your threshold." The question becomes "when do you call in outside counsel or a colleague for a second opinion," and `## Governance team and escalation` in the practice profile (the configuration file the interview writes) is built around consultation triggers, not internal approval levels. Legal aid and clinic users are steered to a supervision model in Part 4 of the interview, covering who supervises and when a matter goes up to the supervising attorney. Government users are asked who in the agency or office owns approval above the attorney's authority.

The setting is recorded in two places in the profile: the `**Practice setting:**` line under `## Company profile`, and the structure of `## Governance team and escalation`.